**I upgraded anthropic-sdk-java to 2.13.0 for Claude Opus 4.6 but I can't find anything for speed mode. Didn't they ship together?**

They shipped two days apart, in separate releases. Version 2.13.0 of the Anthropic Java SDK (2026-02-05) brought Claude Opus 4.6 and adaptive thinking. Support for speed mode was added in the next release, 2.14.0, dated 2026-02-07, where it was the only feature listed. A project on 2.13.0 therefore predates speed mode support. Move your dependency to 2.14.0 or a later version of the Java SDK to get it.